# Planning a mixed Windows, macOS and Linux fleet for Claude Desktop on 3P

Several connection keys in Claude Desktop on 3P behave differently by operating system.

| Topic | Windows | macOS | Linux |
| - | - | - | - |
| `workspaceVmIpv6Enabled` | Supported | Supported | Not supported |
| `broker` sign-in | Web Account Manager | Company Portal | Does not work |
| VM and the PAC file | Gets a copy at each start | Gets a copy at each start | Workspace VM is not proxied |

**Proxying.** `egressProxyUrl` sets an HTTP proxy, and `egressProxyPacUrl` points to a proxy auto-config (PAC) file. The workspace VM on Linux bypasses both. So do EDR (endpoint detection and response) sensors, credential and header helper scripts, update downloads, the OS identity broker and the system browser. On macOS and Windows, a VM that fails to get its PAC copy connects directly until the next start, and the app goes direct whenever it can't fetch the file. Block direct connections if that is unacceptable.

**IPv6.** The boolean `workspaceVmIpv6Enabled` (since version 1.52386.0) gives the workspace VM an IPv6 address so Claude's tools can reach IPv6-only hosts through the device. It depends on the device's own IPv6 working.

**Gateway sign-in.** Setting `inferenceGatewayOidcAuthFlow` (deprecated, still working) to `broker` can satisfy Conditional Access device and token-protection policies. It requires Microsoft Entra ID, an `issuer` in `inferenceGatewayOidc` of `https://login.microsoftonline.com/{tenant-id}/v2.0`, and the redirect URIs for the Entra ID application registration. For Linux desktops, the remaining value is `browser`.